**What the Lens Studio plugin for Claude is**

Lens Studio appears in the Claude marketplace as a plugin for augmented reality (AR) development. Its listing describes it as an agentic AI system that helps users build, debug, and generate Lenses for Snapchat and Spectacles. A Lens is the project that a developer creates in the Lens Studio application, and the extension lets that work happen through natural language interactions inside the developer's existing workflow.

The listing groups the extension's abilities into several kinds of work. The first is construction: it says the extension can build complete Lenses from text descriptions, and that a user can manipulate scene objects, components, and assets conversationally. The second is generation, where the listing claims the extension produces 3D models, textures, and face masks with GenAI, meaning generative AI. A third is diagnosis, since the extension is described as able to debug and analyze a Lens with AI-powered insights.

All of this depends on one condition. The extension needs an active Lens Studio session in order to connect properly, so Lens Studio 5.15 or later has to be launched before the extension is installed. The plugin therefore works alongside the Lens Studio application, which must be running.